**Briefing for an iOS team adding Zoom sign-in**

*The risk.* The Zoom plugin in Anthropic's knowledge-work-plugins repository includes a guide to PKCE (Proof Key for Code Exchange), an OAuth 2.0 extension that it lists as required for mobile apps. The guide describes the flow without PKCE as vulnerable: an attacker who intercepts the authorization code exchanges it using the `client_secret`, obtains the `access_token` and `refresh_token`, and ends up with full account access.

*The method to choose.* PKCE has the app keep a secret `code_verifier` and send Zoom a `code_challenge`. The guide says Zoom supports two ways of deriving the challenge, set by `code_challenge_method`:

- `S256` hashes the verifier with SHA256. It is the recommended value and is listed as supported by all OAuth 2.0 servers.
- `plain` sends the verifier unhashed. It is weaker and exists for legacy support only.

The guide says to always use `S256`.

*What the Swift sample does.* It draws 32 random bytes with `SecRandomCopyBytes(kSecRandomDefault, buffer.count, &buffer)` to make the verifier, and it hashes the verifier's UTF-8 data with CryptoKit's `SHA256.hash(data:)` to make the challenge. The verifier is saved to the Keychain with `KeychainWrapper.standard.set(verifier, forKey: "pkce_verifier")`. Because `base64EncodedString()` yields standard base64, the verifier and the challenge each pass through this chain, which swaps "+" for "-", swaps "/" for "_" and strips the "=" padding:

```swift
.replacingOccurrences(of: "+", with: "-")
.replacingOccurrences(of: "/", with: "_")
.replacingOccurrences(of: "=", with: "")
```

*Errors to watch for.* Three mistakes appear on the guide's list of common ones: failing to store the `code_verifier`, picking the less secure `plain` over `S256`, and exposing the `code_verifier`.